**Q: Why does the ai-governance-legal setup interview want to know which regulations I care about? What does it do with my answer?**

That question opens Part 2, "Regulatory footprint" (2-3 min), of the cold-start-interview skill, the setup interview for the ai-governance-legal plugin in Anthropic's claude-for-legal GitHub repository. It asks, "Which regulations are actually on your radar?" Two other skills in the plugin rely on the reply. /reg-gap-analysis diffs new regulations against the scope you state, so your answer is its baseline for comparison. /policy-monitor only watches regimes you have marked in scope, which means a regime you leave out of the answer is one it will not watch.